**Q: A coworker forwarded me an Anthropic piece about infrastructure holding up agent projects. Who wrote it, and what's the main argument?**

That is "Don't let infrastructure slow down your agent build," a Claude Platform article by Alexander Bricken dated December 14, 2026. It belongs to Anthropic's Notes from the Field series, in which Anthropic's forward deployed engineers and technical deployment leads share best practices from real customer deployments.

The article argues that enterprise agent projects are rarely delayed because the agent is too hard to build. More often they are blocked on data, access and infrastructure. In Anthropic's experience, the delays come from the infrastructure around the agent, which usually belongs to several different teams.